Breaking token usage out by claude.ai Project and by model in one request counts as mixing a Project dimension with another one, and the Claude API restricts that. Keep the range to at most 3 days, supply an `ending_at`, and either set `time_bucket_width` to "1d" or leave it out. The combination is unavailable to API keys of a parent organization. These rules cover any second dimension paired with a Project tag or with `claude_project_id` (Claude Enterprise only) on the beta Get Token Usage By Dimension endpoint, `GET /v1/organizations/analytics/usage`.